Two game developers disagree about how to store player progress. One keeps citing price, the other keeps citing growth, and they never compare their favorites on the same terms.

The Architecture Decision Record (ADR) template in the `/architecture` skill of Anthropic's Engineering plugin puts every candidate through one format. In its Options Considered section, each option gets a table with four dimensions: complexity (rated Low, Med or High), cost, scalability and team familiarity. Lists of pros and cons come after the table.

```markdown
### Option A: [Name]
| Dimension | Assessment |
|---|---|
| Complexity | [Low/Med/High] |
| Cost | [Assessment] |
| Scalability | [Assessment] |
| Team familiarity | [Assessment] |

**Pros:** [List]
**Cons:** [List]

### Option B: [Name]
[Same format]
```

Both developers' concerns, cost and scalability, are then assessed for both options.